**Two `remotes` entries for two transports**

The `remotes` array in `server.json` can hold one entry per transport, letting a remote Model Context Protocol server in the MCP Registry (currently in preview) support Streamable HTTP and SSE simultaneously at different URLs. SSE is deprecated, so the second entry is there only for existing clients.

```json
"remotes": [
  {
    "type": "streamable-http",
    "url": "https://analytics.example.com/mcp"
  },
  {
    "type": "sse",
    "url": "https://analytics.example.com/sse"
  }
]
```